Ten seconds after asking for a Lisbon itinerary, a travel-app user switches to Porto. The app stops the agent, and then its logging code crashes while looking up the review that the stop supposedly ended. No review had begun.

The app uses an outcome in Claude Managed Agents (beta, header `managed-agents-2026-04-01`), where a grader scores the agent's work against a rubric. Sending `user.interrupt` pauses work on the active outcome. The session then emits `span.outcome_evaluation_end` with `result` set to `interrupted`, and the app may start the Porto outcome with a new `user.define_outcome` event.

That end event arrives even when the grader has not evaluated anything yet. If no `outcome_evaluation_start` fired before the interrupt, its `outcome_evaluation_start_id` field is an empty string. The logging code should check for the empty value before matching the end event to a start event.